**Lots of different clients connect to my MCP server. If I start sending bad-argument failures as results with `isError: true`, will older clients stop working, and what do I gain?**

According to Model Context Protocol proposal SEP-1303 (created 2025-08-05, status Final), a server that makes this switch continues to work with all existing clients. A tool result with `isError: true` is called a Tool Execution Error, and it was already one of MCP's error formats. The gain is better model self-recovery: the validation message is forwarded to the model, which can read it and retry `tools/call` with corrected arguments. SEP-1303 documents the design as it was accepted, so look to the current MCP specification for authoritative requirements.